**Period-correct legacy thinking configuration: a silent cost increase**

The period-correct form of a legacy thinking configuration is the version of an old Claude thinking setup that still runs on every model. In a measured Claude migration, this form did not crash; it inflated cost. That outcome is worse than an outright rejection by the API, because a rejection forces a rewrite and a working request gives the developer no reason to look. Auditing request parameters before measuring is how a cost-reduction search guards against it.